**Troubleshooting: late results and stalled calls when async tools run beside server tools or the MCP connector**

These entries cover Claude Messages API agents, on a model such as `claude-opus-5-6`, that use async tools. An async call is first answered with a `tool_result` that has `status: "running"`, and its outcome arrives afterward as a late result. The wait tool is the tool that Claude calls when it has nothing to do or say until a result arrives.

**Symptom: the request succeeded, but Claude didn't act on the finished job's result.**

Check whether the late result was sent together with a response whose `stop_reason` was `pause_turn` and that held an unfinished `server_tool_use` or `mcp_tool_use` block. The API accepts that combination, so no error points to it. Claude might read the result as text inside the other tool's output, mention it to the user, and wait.

Fix: return the paused response with no `user` message after it. Keep the late result queued, and deliver it after the next response that isn't paused.

**Symptom: a server tool or MCP connector call doesn't run until a slow job ends.**

Look at the last response for a `server_tool_use` or `mcp_tool_use` block whose `id` doesn't appear as `tool_use_id` in any later block of that response. Such a call has no result yet, and the API executes it only when the application sends another request. If the response stopped with `tool_use` and also called the wait tool, a loop that leaves the wait call open until the job finishes is sending no request. The server-side call sits idle for the whole time.

Fix: don't hold the wait call in this case. Answer it along with the response's other `tool_use` blocks, and send the request so that the pending call can run.